**Warnings in place of a hard failure**

A developer prompt can point in two directions at once, for example toward a custom meeting UI and toward custom video. The expected handling is to still return a routing decision, attach warnings to it, and keep the routing guardrails in place. This comes from the error handling expectations of the routing reference for `zoom-general`, a skill in the Zoom plugin at anthropics/knowledge-work-plugins, which state: "Conflicting signals do not fail hard; produce warnings and preserve guardrails."